**Q: The repo is definitely in one of our Claude Tag bundles, so Claude should see it from any channel, right? It works in one channel and fails in another.**

Being in a bundle isn't enough. A GitHub repository granted in a bundle that doesn't apply to a channel isn't reachable in that channel, because the bundle's places decide which channels can use its repositories.

To confirm, open the failing channel's page from the **Channels** tab under **Claude's access** in **Organization settings > Claude Tag**, and look for the repository in the **Claude's access** table. If it's missing, open the bundle and, under **Where it applies**, click **Add place**, choose the channel under **Where**, click **Add**, and click **Save changes**. Then start a fresh thread that names the repository.